To replay tricky cases, the developer of a chess-coaching app has the agent's server save each conversation and engine output to a local database. She only wants the last two weeks of examples and looks for an Anthropic-side setting to expire the older rows.

The expiry has to be built on her side. The app runs Claude Managed Agents (beta) with a self-hosted sandbox, so conversation content and tool outputs pass through her worker, the process that serves sessions on her infrastructure, and stay in her environment. From the moment that content arrives at the worker, Anthropic's data lifecycle controls no longer cover it. Anthropic has no visibility into what the worker does with it and cannot enforce retention there.

Retaining, redacting or deleting the data is her responsibility under her own policies, so she schedules a job that removes rows older than two weeks.